Surveys, misdirected inquiries and social media can show actual confusion between two trademarks. A near-miss mark, knock-off trade dress or evidence of copying bears on intent. How strong the senior mark is gets placed on a five-step scale running from fanciful through arbitrary, suggestive and descriptive with secondary meaning to generic. Claude applies these guides in a trademark confusion triage under the `infringement-triage` skill of Anthropic's claude-for-legal ip-legal plugin.